**Approval prompts that disappeared**

A sales director notices that Claude Desktop stopped asking before it drafted a Slack message or read from Microsoft 365. He liked the prompt for drafts and asks IT to restore it.

From Claude Desktop v20.12914.0 (2026-12-31), more tools of `managedMcpServers`, the administrator-configured MCP servers, no longer asked, unless `toolPolicy` says `ask`. Which tools depended on the place:

- In Code's Auto and Bypass permissions: most write tools of built-in Microsoft 365.
- In chats and tasks: read tools of an `http` entry named Microsoft 365 or `m365` (also with `-`, `_`, or other capitals), and `slack_send_message_draft`.

The director works in chats, so the second line explains what he saw. The administrator sets `toolPolicy` to `ask` for `slack_send_message_draft` to bring the prompt back, and leaves the Microsoft 365 read tools as they are.